**When a Plugin version does not pass its content scan**

A Plugin version that fails its content scan cannot be served. The Claude API signals this condition with HTTP status 400 and identifies the affected version through the string field `plugin_version_id`, which is carried in a `ScanFailedErrorDetails` object under `details`. A client handling errors from the organization Plugins resource can recognize the case by its code:

```
error_code: "scan_failed"
```